**Which Claude Code hook events can be filtered by tool**

To limit a Claude Code hook to one tool or a group of tools, put a tool name or pattern in its matcher: `Bash` for a single tool, `Edit|Write` for two, `mcp__.*` for a regular expression. The events that compare the matcher with the tool name are `PreToolUse`, `PostToolUse`, `PostToolUseFailure`, `PermissionRequest` and `PermissionDenied`. When the distinction is whether `Bash` or `PowerShell` is the tool running the command, `PreSkillShellCommand` accepts those two values as well.